**We maintain Claude browser drivers in both Python and TypeScript on Playwright. What's the abort-or-continue pattern in each?**

Both versions of the SDK browser toolset (beta) follow one idea: route every request on the Playwright browser context through `is_allowed` / `isAllowed`, your own function that returns true for a permitted URL and that your URL policy also calls.

```python
class MyBrowser(BetaAbstractBrowserToolset20260801):
    ...

    # Register with context.route("**/*", self._guard)
    def _guard(self, route):
        if not is_allowed(route.request.url):
            return route.abort("blockedbyclient")
        route.continue_()
```

```typescript
await context.route("**/*", (route) =>
  isAllowed(route.request().url()) ? route.continue() : route.abort("blockedbyclient")
);
```

Mind the spelling differences: Python uses `route.request.url` and `route.continue_()`, while TypeScript uses `route.request().url()` and `route.continue()`. Neither version sees WebSocket handshakes, service-worker requests or redirect hops, so those need separate handling.